An office manager at a landscaping company wants a list of possible double payments that is not cluttered with purchases she deliberately spread across several expense categories. The month-end-prep skill in Anthropic's small-business plugin gives Claude an order of work for this. Before flagging any duplicates, Claude is told to group rows by the ledger's transaction id, which is `TxnID` in QuickBooks, and then to compare only transactions with distinct IDs.

The reason is how QuickBooks exports a split purchase. One purchase divided across several general ledger categories shows up as several rows with the same vendor and date and different amounts, all under one `TxnID`. Grouping first gathers those rows into the single transaction they belong to. Since splits of the same transaction are never duplicates, only rows with different IDs remain as candidates for her list.